**`permissions.ask` as a checkpoint for pushes and pull requests**

`permissions.ask` rules let you require human approval for specific commands in Claude Code without leaving auto mode, the permission mode where a classifier model reviews actions. They match the command as written. They matter for git work because auto mode does not prompt when Claude pushes to the repository you're working in or creates a pull request matching your request. The exception is a push or pull request on the blocked list, such as one that sends secrets or sensitive data out of the repository or targets a different repository or organization.